Manifest version 2.0.0 and a minimum framework version of 1.136.0 are the two targets that an SAPUI5 or OpenUI5 app is upgraded to by one plugin in the claude.com marketplace. The upgrade proceeds as a structured workflow divided into five phases, each committed separately. That workflow is provided by the plugin called UI5 Modernization.